Links back to source messages are one of the items Claude Cowork includes in a decision log entry when it uses the suggested thread-to-decision prompt. Each item points to where it came from, either the thread permalink (a direct link to the thread) or the email chain stored in the working folder. Every line in the entry is then one click from the conversation that produced it.